Ingrid, an engineer with a taste for clean abstractions, has two designs for a Model Context Protocol (MCP) change. The first is perfectly consistent, but the client developers who tried it found it painful to implement. The second is slightly irregular, and they had it working in an afternoon.

The MCP design principle "pragmatism over purity" speaks to her choice. MCP makes practical tradeoffs in service of adoption and usability, and it does not pursue theoretical elegance at the cost of real-world utility. When a "correct" design creates friction for implementers, MCP considers whether a "good enough" design serves the ecosystem better. The price is acknowledged openly: some inconsistency, some historical accidents and some decisions that might be made differently with hindsight. Ingrid can propose the second design and cite the implementers' friction as her reason.